Job candidates notice when a very small company sends an email that sounds like a corporate HR department, and it reads as fake. To avoid that, Claude is directed to read the shared voice profile first and then write applicant messages in the owner's own voice. Every applicant gets a response, and nothing goes out until the owner approves it. These instructions come from the candidate communications reference of the hiring-screener skill, found in Anthropic's Small Business plugin in the anthropics/knowledge-work-plugins repository on GitHub.